GrowthBook Skills, a plugin in the Claude marketplace, has a setup command that its listing tells users to run first. It configures the user's GrowthBook API credentials:

```
/growthbook:gb-setup
```

After that, the user can try the plugin's other commands. For example, this one creates a new feature flag:

```
/growthbook:flag-create
```